# Tracing a URL through multiagent and async sessions

In Claude Managed Agents (beta), `web_fetch` checks where a URL came from before opening it. Five sources are accepted: user message text (relayed end-user text included), a `user.define_outcome` event's description, a web search result's address, a previously fetched non-PDF page that shows the full URL, and the result of a directly called custom tool that is not marked `is_error: true`. A custom tool is one your application runs.

**Across agents.** In a multiagent session, a URL keeps its origin when one agent passes it to another. If agent A found an address in a search result and hands it to agent B, B can fetch it. If A saw it only in `bash` output, B cannot. A custom tool result from a direct call is an accepted source even when Claude wrote the text, as happens with a tool that repeats its input.

**Through scripts.** With async tools, Claude calls custom tools from scripts instead of directly. A URL in such a result becomes eligible in two steps: Claude reads that the script has ended, and then Claude writes the entire URL in a message or a later script. After that it can count, unless the result is marked `is_error: true`. This applies even when the tool merely returns input that a script assembled.

**What the check is worth.** It lowers the odds that injected text constructs a URL carrying private data. It does not remove them, since end-user text, search results, fetched pages and custom tool results still introduce addresses. Keep `allowed_domains` set on the tool, and limit the environment's network too, because that list does not restrict `bash`. The Messages API has a similar rule, but its list of sources differs.